**Q: `remote_tool_result` with a `code` in a Compliance API remote session transcript. Meaning?**

That Control block (`type: "control"`) means the server refused a request about a tool call on the user's computer, and `code` gives the cause:

- `no_approval`: it found no matching approval.
- `policy_refused`: a policy, setting or limit does not allow it.
- `trusted_device_required`: it did not confirm that the session is on a trusted device.
- `unbound`: it did not confirm that the session has a linked computer.
- `tool_host_no_live_grant`, `bind_surface`, `not_served`: it could not send the request by this route, and the session can have another.
- `serving_disabled`: it was not sending requests at the time, or the request was canceled.
- `invalid_request`, `unsupported_protocol`: it could not read the request.

The "Retrieve remote session messages" endpoint may add more values.